A team building a recipe and meal-planning app has no unusual requirements for its Claude integration and just wants a sensible default. They also want to keep open the possibility of a US Data Zone Standard deployment.

In Claude in Microsoft Foundry, the hosting option "Hosted on Azure" suits them. It is the option recommended for most workloads, and it is an Anthropic-operated service running on Azure infrastructure. It supports two deployment types, Global Standard and US Data Zone Standard, whereas the alternative, "Hosted on Anthropic", supports only Global Standard.

The limit to check is model availability. Hosted on Azure carries some Opus, Sonnet and Haiku models, which is a subset of the Claude models on Foundry. The team should confirm that the model they want is among them, then select Hosted on Azure while configuring the deployment.